**Worked example: steering a long coding-agent session on `claude-opus-5-6` (Claude Messages API)**

An agent harness, the application loop that runs tools and sends results back, has accumulated dozens of cached turns. Prompt caching hashes `tools`, then `system`, then `messages`, and only an exact byte match up to the cache breakpoint produces a hit. The harness therefore leaves earlier content alone and delivers new instructions as mid-conversation system messages, which are `role: "system"` entries appended to `messages`.

**A new policy arrives.** The team wants safer queries. The harness appends:

```json
{"role": "system", "content": "From now on, write all SQL as parameterized queries."}
```

A persona change would be handled the same way, as would fast-changing context needing system-level weight, like a session deadline or a freshness note.

**A mode is switched on.** The user enables a session-level mode that permits an expensive capability, automatically launching multiagent workflows. One system message grants standing consent. The harness follows up with a brief refresher every several turns and sends an exit notice once the mode is disabled.

**The environment shifts.** Files change on disk, and later the remaining token budget drops below the harness's threshold. Each observation goes in as a system message, giving it the standing of an operator-level fact.

**A recurring nudge.** After batches of tool results the harness sometimes notes that "the user hasn't heard from you in a while." Copies of this should not accumulate, so it uses a turn-scoped system message. That message renders for one turn, is free from then on, and needs no removal from the history.